`budget` (`Budget` in C# and Go) is optional, but the window for supplying it is narrow. In Claude Managed Agents (beta), this object caps what a session can spend, and it can be attached only in the request that creates the session. A budget that was attached then can be changed or removed later. The reverse is not possible: a session that began without a `budget` cannot have one added at any later point.